**Q: Our C&D draft just got approved. Does the claude-for-legal skill give us anything to track what's left to do?**

It does. Once a draft is approved, the cease-desist skill in the ip-legal plugin of Anthropic's claude-for-legal repository tells Claude to write a post-send checklist to `<matter-folder>/cease-desist/<slug>/checklist.md`. The checklist covers these items:

- final read by the approver
- all `[VERIFY]` markers resolved
- all `[CITE]` placeholders filled and verified
- privilege markings stripped from the outgoing letter
- approver signed
- delivery method executed
- proof of delivery retained
- compliance deadline calendared
- an escalation plan if there is no response
- the matter created in `matters/` if it does not already exist